**Do I overwrite the old tool result when `AGENTS.md` changes?**

*I deliver an untrusted `AGENTS.md` to Claude as a tool result. What's the procedure, first load and updates?*

Never overwrite; append. There are two ways to load it on the Claude API. You can tell Claude to read the file with a tool, leaving the file's text out of your message. Or you can write the call yourself after the next user message:

1. Append an `assistant` message with a `tool_use` block for a declared file-reading tool.
2. Directly after it, append a `user` message whose `tool_result` carries the file and has a `tool_use_id` matching that block's `id`.

Both messages stay in the history. When the file changes, add another pair with a new `id` and leave the earlier pairs where they are.